**`var(--name)` with Claude's host style variables in an MCP App**

An MCP App, a widget that Claude renders in a sandboxed iframe, reads Claude's host style variables with the ordinary CSS `var(--name)` function. This works once the variables are on `:root`. In the TypeScript SDK `@modelcontextprotocol/ext-apps`, `applyHostStyleVariables` puts them there: it writes each entry of `styles.variables` from the `hostContext` object that Claude passes on `connect()` as a CSS custom property.

```ts
if (ctx.styles?.variables) applyHostStyleVariables(ctx.styles.variables); // ctx is the host context
```

```css
.card {
  border-radius: var(--border-radius-md, 8px);
}
```

The second argument, `8px`, is a fallback for rendering outside a host.